**Three values for where a profile stands in a program**

Anthropic approves capabilities or exemptions for a platform's end customers through programs, and a Claude API user profile's status in one of them reads `active`, `pending` or `rejected`. To learn what one of those words signifies, a caller looks at the `status` field of the particular program, which defines the values for that program. The type behind the three values is `UserProfileProgramStatus`, which appears in the Enterprise Frontier Safeguards program object like this:

```
status: UserProfileProgramStatus
```